**A 400 error when sorting grouped or filtered plugin usage**

A plugin usage request that groups results, or filters on `product`, `rbac_group_id` or `user_id`, returns 400 if it also asks explicitly for the default sort field `plugin_name` or sends `order` with no sort field. This request is rejected:

```
GET /v1/organizations/analytics/plugins?group_by[]=user_id&order=desc
```

The other supported sort fields are `distinct_user_count`, `install_count` and `invocation_count`, and an unrecognized field also yields 400. On this beta Claude API endpoint, the sort field is chosen with `order_by`.